**Q: All my checks passed on the second call of a Claude file upload. What's the last step, and can I wipe the staging copy immediately?**

Finalize the file that you checked by copying it out of staging, then run the tool and return its result. That is the last step of an upload's second call under the experimental MCP File Uploads and Downloads extension (`io.modelcontextprotocol/files`). If you can't finalize the file, return a result with `isError: true` and don't run the tool.

Don't wipe staging yet. Keep the staged bytes until `requestState` expires. That is the string your server issued on the first call, and it should last about an hour, or about two hours with several upload targets.